**Fallback models that can't take a thread's conversation**

A fallback model named through `fallbacks` is usable on a Claude API message thread (beta) only if the API can rebuild the stored conversation for it. Otherwise the API moves past that model and reports no error. Claude Opus 5.5 might be skipped on a Claude Opus 5.6 thread, as might Claude Sonnet 5.5 on a Claude Sonnet 5.6 thread. When the requested model refuses and no fallback remains, the refusal is what you receive. Sending the full conversation without a thread makes a skipped model reachable.